**Q: So when an agent tabs away from my Zoom Contact Center app, I should leave the data alone and only wipe it once the engagement is over?**

Correct. The Zoom plugin's Contact Center lifecycle guide, found in Anthropic's knowledge-work-plugins repository, warns against "Hard cleanup on tab switch instead of engagement end." Its recommended pattern finalizes or clears an engagement's data when that engagement reaches its end state. The guide gives a related warning against "Assuming visibility equals process lifetime." Whether something is visible and whether the app's process is still running are separate questions: the app instance may remain alive while the visible context changes, as agents move between active engagements.